Three pixel values govern card and chart sizing in dashboards made with `/build-dashboard`: 200px, 400px and 300px. The first is the minimum column width for KPI cards, set by `repeat(auto-fit, minmax(200px, 1fr))` on `.kpi-row`. The second is the minimum column width for charts, set by `repeat(auto-fit, minmax(400px, 1fr))` on `.chart-row`. The third is the tallest a chart canvas may be. Both rows are CSS Grid layouts, and the rules come from the build-dashboard skill in Anthropic's Data Analyst plugin.

```css
.chart-container canvas {
    max-height: 300px;
}
```